Instruction following, the building of agents and agentic workflows, and intelligence are the strengths that one legal technology executive credited to Claude. He called Claude "brilliant" at the first two and said that its "exceptional intelligence is what truly sets it apart for us." The assessment is a customer's own, quoted by Anthropic in a customer story, and it comes from Legora's CEO, Max Junestrand.